**Q: Design review question: someone proposed a "solve, then format" pipeline for Claude Sonnet 5.5, with separate requests for the answer and the JSON. Approve it?**

It works, but it's expensive. In testing on Claude Sonnet 5.5 tasks that need a few steps of working out and a JSON result, using one request for the answer and another for the JSON produced high answer accuracy and high JSON compliance. Cost and latency were both very high.

Before accepting that, try the single-request options. Use structured outputs where available, with adaptive thinking, and either end the system prompt with `Think the problem through before you answer.` or run at `xhigh` effort. At `high` effort, that line brings accuracy close to `xhigh` for a modest increase in output tokens.